**`fallback_message` entries**

`fallback_message` is an entry type in the `usage.iterations` list of Claude's beta Messages API. It reports token usage for the fallback-model attempt of a server-side fallback request, and its presence signals that a fallback model served the response. It is the terminal entry of a fallback-served turn: when a fallback hop's output is the returned message, the iteration that completed it carries this type in place of `message`. A declined hop produces `message` entries, as do the earlier tool-loop iterations of the hop that served the response.